Verification is the closing task in linking an AWS account or Google Cloud project for Claude Platform user profiles, and it falls to the person who started the link. They go back to Anthropic's Verification Portal, which might ask what the account or project is used for. **Customer use** is the selection for one that serves end customers, and a later change to the answer might require Anthropic support. The portal displays **Linked** when the link is complete.